**Prompt engineering for images sent to Claude**

Prompt engineering applies to images in the Claude API in the same way that it applies to text: the techniques that improve text results are the key to good image results as well. Simple prompts often lead to poor output. A message that holds a picture of marbles and asks only "How many marbles are in this image?" might come back from Claude with an incorrect count.